Would removing `eager_input_streaming` from our tools make the broken parameters go away? My manager wants it switched off for that reason.

It would change where the failure appears, not whether it exists. Under the Claude API's buffered default, where each tool parameter is held and validated before being emitted, the server would have delivered the same broken parameter as a single string value. Eager mode moves that failure to the client; it does not create it.

What the setting really changes is timing and responsibility: fragments stream as they are generated, and your client must validate input against the tool's schema, run tools only when `stop_reason == "tool_use"`, and guard parse errors. Leaving it off is the right call when the client has no way to handle invalid JSON.